# How to Upgrade the Zoom iOS Meeting SDK

These steps follow the iOS versioning and compatibility reference in the Zoom plugin's Meeting SDK skill. The Zoom plugin is a partner-built Claude plugin for Zoom integrations, kept in Anthropic's `knowledge-work-plugins` repository, and the recommendations below are the plugin's.

1. **Fix the release.** Pin the app to an exact release of the SDK package. During an upgrade, the pin moves from one exact release to another.

2. **Check the methods again.** In the reference's words: "Re-verify category/protocol method availability on upgrades." Go through the SDK's category methods and protocol methods that the app depends on and confirm that each one is still available in the new release.

3. **Repeat the interruption tests.** Background flows and audio interruption flows should be re-tested. The advice applies to every upgrade, so a pass on an earlier release does not carry over to the next one.

4. **Write down what changed.** The changelog file inside the SDK package only links externally. For that reason the plugin tells developers to keep their own integration delta notes, meaning a record of what differs for their integration, with one set for each release.

As an example, a team moving its iOS meeting app to a new SDK release would update the pinned release, confirm its category and protocol methods, run its background and audio interruption tests, and then add an entry for that release to its own delta notes.